`server.resources.limits.memory` in the old Kubernetes values, or the server's service in the old `docker-compose.yml` on Docker Compose, is where a self-hosted Claude Managed Agents rollback repeats the server's memory limit. Set it to whatever limit your server has now, before starting the old release. A session that has outgrown the old release's limits ends permanently at its next turn.